**The 10,000-character cap on Claude Code hook output**

The output cap for Claude Code hooks is 10,000 characters. It covers the `additionalContext`, `systemMessage`, and `initialUserMessage` strings that a hook returns in JSON, as well as a hook's plain stdout. Claude Code measures each string on its own, even when several hooks run for the same event. With JSON output, every field is measured separately, whereas plain stdout is measured whole, as a single piece of text.